**How do I force, or block, tool calls in an MCP sampling request?**

Set `CreateMessageRequest.params.toolChoice`. In Model Context Protocol sampling, where a server asks the client for an LLM generation, this field takes one of three modes:

- `{mode: "auto"}` is the default and leaves the decision about using tools to the model.
- `{mode: "required"}` means the model MUST use at least one tool before completing.
- `{mode: "none"}` means the model MUST NOT use any tools.

Inside the `params` of `sampling/createMessage` it looks like this:

```json
"toolChoice": {
  "mode": "required"
}
```

Sampling is deprecated as of protocol version `2026-07-28`, which means new implementations SHOULD NOT adopt it and existing ones SHOULD migrate to direct LLM provider API integration.